**Decision Guide: Is "Introduction to Claude Tag" the Right Starting Point?**

Claude Tag is Claude working in a team's channels and threads, where people write to it as they would to any teammate. Claude Academy offers a course on it called "Introduction to Claude Tag". Three questions settle whether to begin there.

**1. Are you responsible for setting Claude Tag up for other people in your organization?**
If so, start with the admin setup guide instead of the course. If you are a knowledge worker who has recently been given Claude Tag in your channels, the course was written for you, so continue to the next question.

**2. Are the two prerequisites in place?**
Your team's workspace must have Claude Tag installed, and you must have access to it in one channel or more. With both in place, you can begin.

**3. Have you used Claude in a chat before?**
Either answer is fine. Earlier chat experience helps, but the course does not require it.

**What you will learn.** The course covers three skills: handing work to Claude, checking the results, and making Claude more useful to your team over time. Three habits run through every lesson: working with Claude as you would a colleague, working where the team works, and extending trust a step at a time.

**Two sample cases.** An analyst who gained access to Claude Tag in her project channel last week and has never chatted with Claude should take the course. An operations manager asked to roll Claude Tag out to three departments should open the admin setup guide first.